Marcus asked Claude to fix a bug in his web app, and halfway through the work it turned out that the cause lay in a shared library stored in another repository. He had never attached that library to his Claude Code project.

In Claude Code Projects (public beta), a cloud thread, meaning the cloud session that Claude starts for one task, can add a missing repository to itself when the task needs it. A note in the thread tells Marcus that the library was added to this thread only.

Two consequences follow. The clone happened partway through the task, so the library's `CLAUDE.md` was absent when the thread started. The next thread also starts without the library. If Marcus wants every cloud thread to begin with it, he adds it to the project, for example in **Project settings > Environment**.